The Claude Academy scope for an Enterprise Admin API key is `read:academy`. Through the Admin API, it lets the key read Claude Academy enrollments, and the data it can read includes members' email addresses. Since this is not a Compliance API scope, an organization owner cannot select it and has to ask the primary owner.